`container["skills"]` in a Python SDK `client.messages.create` call accepts several entries, which lets one Claude request combine Agent Skills. An entry names a Skill by `type`, `skill_id` and `version`. Pre-built (`anthropic`) and uploaded (`custom`) Skills can be mixed, and the code execution tool must be in `tools`.

```python
client = anthropic.Anthropic()

response = client.messages.create(
    model="claude-opus-5-6",
    max_tokens=4096,
    container={
        "skills": [
            {"type": "anthropic", "skill_id": "xlsx", "version": "latest"},
            {"type": "anthropic", "skill_id": "pptx", "version": "latest"},
            {
                "type": "custom",
                "skill_id": "skill_01AbCdEfGhIjKlMnOpQrStUv",
                "version": "latest",
            },
        ]
    },
    messages=[
        {"role": "user", "content": "Analyze sales data and create a presentation"}
    ],
    tools=[{"type": "code_execution_20250825", "name": "code_execution"}],
)
```